An unattended e-book indexer on the Claude API works through a manuscript over many requests. Its developer wants Claude to spend tokens sensibly over the whole book and has been lowering `max_tokens` to get there, which only ends some responses early.

Two limits count tokens, and they differ in scope and force. `max_tokens` is a hard stop: the API enforces it on one response, and Claude cannot see it. With thinking on, it covers thinking and tool calls as well as text, so a low cap can end a request before any answer is written. It serves as a backstop.

A task budget is one allowance shared by every request in the loop. Claude sees it counting down and can pace itself, but nothing enforces it. It suits unattended loops like this one. A budget that is too tight can make Claude stop early or scale the task down, and changing it mid-task invalidates the cache.